**`CLAUDE_CODE_DISABLE_DANGEROUS_RM_TIMEOUT` in Claude Code**

`CLAUDE_CODE_DISABLE_DANGEROUS_RM_TIMEOUT`, set to `1`, changes how Claude Code treats critical-path removals, the dangerous deletes such as `rm -rf ~`. In `bypassPermissions` mode, the terminal prompt loses its time limit and the VS Code chat panel asks you. In `auto` mode, the classifier model decides in the terminal, the VS Code chat panel, `-p` runs, and Agent SDK sessions. The variable belongs in the environment that starts Claude Code, such as your shell or the Agent SDK's `env` option. A Claude Code settings file is not the place for it.

```bash
export CLAUDE_CODE_DISABLE_DANGEROUS_RM_TIMEOUT=1
claude
```